`maximum of 2 non-archived certificates` appears in the setup log, with status 400, when a Claude Enterprise MCP tunnel has no room for a new certificate authority (CA). Fix it in three steps:

1. With an Owner, revoke an unused certificate.
2. Run setup again. If you removed the install whose setup failed, add the cluster or the host again instead.
3. Test the tunnel with a tool call.

Choose the certificate carefully. Once a CA is revoked, requests fail immediately on any install that still uses it, until an Owner adds it again or you replace it.